**Q: We have two services on Claude Mythos 5.1: one on Claude Managed Agents, one with hand-rolled requests that rewrite the system prompt. Which needs testing before Claude Mythos 5.2?**

Test the hand-rolled one. On Claude Mythos 5.2 and Claude Fable 5.2, the API returns a 400 error when a request fails the prefix check, which looks for changes to `system`, `tools` or earlier messages ahead of a thinking block.

Nothing changes for the Claude Managed Agents service. The same is true whenever Claude Code, claude.ai or the Claude Agent SDK builds the requests.

Your second service builds its own requests and alters the system prompt, so test it before switching. That advice covers any custom code that alters the system prompt, tools or history, whether it runs on Claude Mythos 5.1 or Claude Fable 5.1 today.